**Q: Why hash prompts with SHA-256 in an agent script? It looks like overkill for a demo.**

The hash is the key of a small journal that makes the run resumable. In the Claude API orchestration-mode example (Python SDK), a fan-out can spawn dozens of parallel subagents, and restarting it from the beginning is expensive. The journal is content-addressed, meaning each result is stored in a local JSON file under a digest of the prompt that produced it. The lookup happens before a subagent is dispatched:

```python
key = hashlib.sha256(prompt.encode()).hexdigest()
cached = _load_journal().get(key)
if cached is not None:
    return cached
```

A recorded result is returned without running the subagent again. If you interrupt the run and start it over, only the subtasks that never completed are recomputed.